An operations manager with no legal training is about to send an impact assessment to an enforcement body and has not shown it to counsel. Before a DPIA or equivalent goes to a regulator, the pia-generation skill in Anthropic's privacy-legal plugin tells Claude to read `## Who's using this` in the config CLAUDE.md. If the role is Non-lawyer, Claude is to ask whether an attorney has reviewed it and not proceed without an explicit yes. Without review, the skill calls for a 1-page brief to bring to an attorney: regime and regulator, why the submission is being made (mandatory or voluntary), risks identified, residual risk, flagged uncertainty, and three things to ask before filing. It also points to the professional regulator's referral service, such as a US state bar or the SRA/Bar Standards Board in England & Wales.